At https://platform.claude.com/cookbook/latency-optimization-latency-optimization, the Claude Cookbook offers its notebook on latency optimization for the Claude API. The notebook is runnable, so a developer can execute it while following along. What it constructs is a latency eval, that is, an evaluation of latency, and the subject of that eval is a sample agent. Latency means the time a model takes to process a prompt and generate its output.